The founder of a small software company would like to hand off a task at bedtime and find finished work at breakfast. He doubts that an agent can last the night without stopping to ask permission.

Kai Zhou, a staff software engineer at the autonomous driving company Nuro, described such a run in Anthropic's article of August 7, 2026. He used auto mode in Claude Code, the setting in which a classifier evaluates each action and the user is not asked to approve every command. "The other day, I kicked off an agent at 10 p.m. and it kept running until 5 a.m.—and it gave me three PRs in the morning," Zhou said. PRs are pull requests. He added: "I think it's pretty impressive. Only auto mode enables this kind of workload."

This is one engineer's account of one night, on a team whose overnight tasks have a clear, measurable signal.